**Pairing session: who approves a paused tool call?**

Two developers are reading a Ruby event loop for Claude Managed Agents (`client.beta.sessions.events`). The branch on screen:

```ruby
in :"agent.tool_use" | :"agent.mcp_tool_use"
  puts "\n[Using tool: #{event.name}]"
  if event.evaluated_permission == :ask
    client.beta.sessions.events.send_(
      session.id,
      events: [{
        type: "user.tool_confirmation",
        tool_use_id: event.id,
        result: approve(event) ? "allow" : "deny"
      }]
    )
  end
```

**Noor:** Why are two event types on the same line?

**Teo:** One is a built-in tool call and the other is a call to an MCP server's tool. We treat them alike: `event.name` gives the tool's name, and `event.evaluated_permission` tells us whether the call is held for approval.

**Noor:** Our agent's permission policy is `auto`. I assumed only `always_ask` would pause.

**Teo:** Either can. `always_ask` produces `:ask`, and so does `auto` when it reaches no determination for a call.

**Noor:** I searched the gem for `approve` and found nothing.

**Teo:** It's ours to write. It can prompt a person or apply a rule we define. Its answer becomes `result`, either `"allow"` or `"deny"`, and `tool_use_id` carries the paused event's `id`.

**Noor:** For the demo I could have it return `true` every time.

**Teo:** No. Allowing every paused call is never acceptable. Put a prompt in it, since you'll be at the keyboard:

```ruby
def approve(event)
  print "Allow #{event.name}? (y/n) "
  $stdin.gets&.strip == "y"
end
```

**Noor:** And when this runs overnight from the scheduler?

**Teo:** Nobody is watching then, so the answer is `"deny"`. We still send the confirmation, only with that result.